Claude Duet, a proactive agent that can keep working toward a goal while its user is away, calls for two preparations before the user sends it a prompt for a bigger goal. The first is connecting the user's apps, and the second is turning on notifications. The prompt can be built beforehand, and it should be sent once both of those steps are done.